Claude Fable 5 already stood out as a model that "crossed the line and came over to our world," Rakuten's Yusuke Kaji said in Anthropic's July 2026 article, although he thought society had not yet found the "model–task fit" for it. Kaji also held Anthropic to its own advice, which is to build for the model coming in three or six months rather than the current one.